For Claude to reach a plugin's real MCP servers during a Claude Code eval, you must both start the servers and grant their tools. Be aware that those processes execute as your user and are not confined by the run's sandbox. Tool grants follow the pattern `mcp__plugin_<plugin>_<server>__<tool>`:

```bash
claude plugin eval . --mocks off --allow-tools "mcp__plugin_my-plugin_github__*"
```

To start every server, `claude plugin eval` (v2.1.269 or later) takes `--mocks off`; to start only those lacking mock files, use `--allow-real-servers`.